Once a Claude Managed Agents session hits its budget cap, a client can still wrap up what was in progress but cannot hand the agent anything new. It can confirm a tool call with `user.tool_confirmation`, deliver a result with `user.tool_result` or `user.custom_tool_result`, or send `user.interrupt`. These four are the settle events, and they are the only events that the paused session takes. The session sits at `idle` during this pause, which is identified as `budget_reached`.